# Retry or give up? Refused mod calls in `claude -p` runs and Agent SDK sessions

A `claude -p` run or an Agent SDK session can refuse a call that a Claude Code mod makes through the mods API (`$`). Where you find the reason depends on the call. `$.prompt.submit` resolves with `{ drop: '<reason>' }`, for example `{ drop: 'the run reached its --max-turns limit' }`. `$.agent.spawn` resolves with `{ deny: '<reason>' }` and starts no subagent. `$.command.run` rejects with an error whose message ends with the reason.

| Reason | What it means | Can a later retry work? | What to do |
| :- | :- | :- | :- |
| `the session was stopped and nobody has sent input since` | The run was interrupted, for example with the Agent SDK's `interrupt()` | Yes, after the next message from the user or the SDK application | Repeat the call from a `turn.complete` hook |
| `the run reached its --max-turns limit` | Turns from the mod's prompts and from subagents it spawns reached `--max-turns` or the SDK's turn limit | Only if the run takes another prompt from the user or the SDK application, which resets the count | Start with a higher limit, or stop making the call |
| `the run is past its --max-budget-usd limit` | The run's total cost so far is over the limit | No, because the total keeps adding up across prompts | Raise `--max-budget-usd` or the SDK's spend limit, or stop making the call |
| `the host has ended its input` | The run is ending, for example because the SDK application ended its streaming input or stdin closed under `--input-format stream-json` | No | Stop making the call |

For the last reason, whoever starts the run can avoid the refusal next time by keeping that input open until the mod has no more calls to make.